**`$1` or `$ARGUMENTS` inside an argument value (Claude Code skills)**

Placeholder text such as `$1` or `$ARGUMENTS` that arrives inside an argument value is inserted by Claude Code as literal text and isn't expanded. Suppose a skill's body contains `Summarize $0`, where `$0` is the first argument, and you run:

```text
/summarize "$ARGUMENTS from yesterday"
```

Claude receives `Summarize $ARGUMENTS from yesterday`. The `${CLAUDE_*}` variables are different: Claude Code still replaces variables such as `${CLAUDE_SKILL_DIR}` after it inserts the arguments.